**Q: Opposing counsel pleaded both equitable estoppel and waiver. What baseline elements will the claim-chart skill in claude-for-legal start me from for each?**

For equitable estoppel, the element templates in Anthropic's claude-for-legal repository list four elements, worded this way: the defendant's conduct or representation, the plaintiff's reliance on it, a detrimental change in the plaintiff's position, and injustice if estoppel is not applied.

Waiver is shorter, with two elements. A known right must exist, and that right must have been voluntarily relinquished, meaning intentionally and with knowledge.

Both are baselines from the litigation-legal plugin's library, not statements of controlling law. Check them against your jurisdiction's pattern jury instruction or governing statute, and edit the lists before you map evidence to them.